**Create Invite endpoint in the Claude API**

Create Invite is the Claude API endpoint that invites a user to join an organization by email. It is called with a POST request to the address below, and the JSON body carries the person's `email` and the `role` they are to receive.

```
POST https://api.anthropic.com/v1/organizations/invites
```

The roles it accepts depend on the organization type. Console and API organizations accept `user`, `developer`, `billing` and `claude_code_user`, while Claude Enterprise organizations accept `user` and `managed`. The `admin` role cannot be assigned through the API.